Listing Claude Managed Agents on Amazon Bedrock with the beta `GET /anthropic/v1/agents` endpoint yields nine fields per agent. Four identify it: `type` (always `"agent"`), `id`, the human-readable `name` and `resource_arn`. Two describe its model and revision: `model` and `version`. Three are timestamps: `created_at`, `updated_at` and `archived_at`. These objects sit in the response's `data` array, and their type name is `BetaManagedAgentsBedrockAgentListItem`.